**Q: I'm new to monitoring tools and don't want to hand-write config. How does the Claude Code ROI guide get Prometheus running?**

It uses ready-made configuration files. Kashyap Coimbatore Murali's Claude Code ROI guide, part of the anthropics/claude-code-monitoring-guide repository, has you clone a configuration repository and start the stack with Docker Compose:

```bash
# Clone the configuration repo
git clone https://github.com/katchu11/claude-code-guide
docker-compose up -d
```

The repository being cloned is `katchu11/claude-code-guide`, and `docker-compose up -d` brings up the monitoring setup. Prometheus is the component the guide relies on for dashboards and historical data about Claude Code usage. Once the stack is running, you still have to point Claude Code at it by setting its telemetry environment variables, including `OTEL_METRICS_EXPORTER=otlp` and the local endpoint `http://localhost:4317`.